`mentionPatterns` is a top-level array in `access.json`, the config file of the iMessage plugin for Claude Code. Its elements are case-insensitive regexes, and a message that matches one counts as a mention of the assistant. Groups that use `requireMention`, the setting that limits responses to mentions, require this key, since iMessage has no structured mentions of its own.

```jsonc
"mentionPatterns": ["^claude\\b", "@assistant"],
```